# Worked Example: Following Up on a Recorded Call with Zoom for Claude

Suppose a project lead has added the Zoom for Claude connector to Claude and needs to follow up on a recorded design review. The steps below use abilities that the connector's Claude marketplace listing describes.

**Step 1: Find the moment.** The lead remembers that the launch schedule was discussed but not when. She asks, "At what point in the design review did we talk about the launch schedule?" The listing says that users can ask questions like this to quickly locate the exact moment a topic was discussed in a meeting recording.

**Step 2: Open the recording's resources.** Zoom for Claude gives access to resources that belong to a specific recording. These include transcripts, summaries, next steps, and playback links. The lead reads the transcript around the schedule discussion and checks the next steps.

**Step 3: Turn the material into work.** Drawing on the transcript, the summary, and the shared materials, she asks for the action items, a set of notes, and an agenda for the next review. Identifying action items, capturing notes, generating agendas, and following up are all uses that the listing names.

**Step 4: Know the file and note tools.** Five of the connector's tools deal with files and notes: `create_new_file_with_markdown`, `get_file_content`, `hub_create_file_from_content`, `hub_get_file_content`, and `my_notes_get_note_content`. Going by their names, two of them create files and three of them get content, either from a file or from a note.